**`Error output: Check stderr output for details`**

This line in a `ProcessError` message from the Python Claude Agent SDK is fixed text. It is not the error output of the Claude Code process, and the exception's `stderr` attribute contains the same fixed text, so reading that attribute reveals nothing more. To see what the CLI really wrote to stderr, pass a `stderr` callback in `ClaudeAgentOptions` and log what the callback receives.

```python
options = ClaudeAgentOptions(stderr=print)  # or your own logging function
```